Kenji wrote his own trimming function for a long-running travel planning agent: once the conversation gets big, it chops off the oldest messages. It is crude, and he keeps adjusting it by hand.

Context editing in Claude does this management automatically, so that long sessions stay manageable. It offers two strategies. Tool use clearing (`clear_tool_uses_20250919`) clears old tool results when the context grows large. Thinking management (`clear_thinking_20251015`) manages extended thinking blocks and requires thinking to be enabled. Triggers and retention policies are configurable, so Kenji can set when clearing starts and what is kept. Since his agent's bulk comes from flight and hotel search results, tool use clearing is the strategy that matches his case. The Claude Cookbook notebook "Memory & context management with Claude Sonnet 4.6" covers configuring context editing for long-running sessions.